A user who wants to see who owns a specific address and what its property characteristics are, to pull climate risk scores across a portfolio, or to check a given market's home price trends and forecasts can, by Cotality's account, do each of these in Claude. Those are the examples Cotality gives in the Claude marketplace listing for Cotality's MCP server, which gives access to property data and analytics.